To install a Claude Code plugin at project scope from your shell, give the scope as a value: `claude plugin install <plugin>@<marketplace> --scope project`. The option that does this is `--scope`. A spelling in use that turns the scope into its own flag, `claude plugin install <plugin> --project`, isn't recognized, and the `claude` binary answers it with `error: unknown option '--project'`.